A bicycle-repair chat app on `claude-haiku-5-5` displays a "conversation almost full" bar. Its developer added a parts-lookup tool to chats already under way, and now the bar itself fails with HTTP 400:

```text
Invalid `signature` in `thinking` block. The block is bound to a different conversation.
```

The bar is fed by token counting on the Claude API, which runs the prefix check on thinking blocks (Claude's earlier reasoning, sent back in the history). A block fails when content before it, here the `tools`, changed after Claude produced it. Counting therefore returns the same 400 error as a Messages request.

Retrying cannot work, because the history still holds the change. To stop the errors, set `thinking.block_binding.prefix_mismatch_behavior` to `"drop_block"` and send `anthropic-beta: thinking-binding-controls-2026-08-01` on every later request. The long-term fix is append-only code.